**How Remote Control connects to your machine**

Remote Control, the Claude Code feature for continuing a local session from claude.ai/code or the Claude mobile app, uses outbound HTTPS requests only. Your local session never opens inbound ports on your machine. On startup it registers with the Anthropic API and polls for work. Once you connect from another device, the server routes messages between that web or mobile client and your local session over a streaming connection.